A tool that sends email, searches a database or fetches weather should say so in its identifier. For Claude API tool definitions, the recommended practice is a clear, descriptive `name`, such as `send_email`, `search_database` or `get_weather`. The inputs need explanation too, so each property listed in `input_schema` (the tool's input JSON Schema) gets a `description` string. A temperature unit parameter would look like this:

```json
"unit": {
  "type": "string",
  "enum": ["celsius", "fahrenheit"],
  "description": "Temperature unit"
}
```